A developer at a payroll-software vendor runs a trial request from the terminal to pull prospect details out of an email. She scans the top level of the response for keys like `email`, finds none, and suspects her layout was ignored.

She is looking in the wrong place. With Claude structured outputs, where a JSON schema in `output_config.format` shapes the reply, a request made with cURL or `ant messages create` returns the matching JSON inside the response's text content block. For a `claude-opus-5-6` request whose schema requires `name`, `email`, `plan_interest` and `demo_requested`, that block holds JSON like this:

```json
{
  "name": "John Smith",
  "email": "john@example.com",
  "plan_interest": "Enterprise",
  "demo_requested": true
}
```

Her script should take the text of that block and parse it as JSON.